A backend developer pastes the commit hash and package version into the chat every time she asks for help shipping her app. She would like those details gathered for her, and the rollout steps spelled out.

The example `commands/deploy.md` in the plugin-dev plugin's command-development skill shows how a Claude Code plugin command injects live context with inline bash, written as `!` followed by a command in backticks:

```markdown
Current git state: !`git rev-parse --short HEAD`

Build info: !`cat package.json | grep -E '(name|version)'`
```

The first line supplies the git state and the second the build info. Its frontmatter sets `allowed-tools: Read, Bash(*)`. A seven-step checklist follows: validate configuration settings, build the application for the environment, run pre-deployment tests, deploy to the target environment, run smoke tests, verify deployment success and update the deployment log. The prompt ends by asking for deployment status and any issues encountered.